**Static Rules and Living Models: The Design Argument Behind Artemis**

Anthropic's case study of the cybersecurity startup Artemis opens with a mismatch in speed. AI-powered threats, it says, can now move from initial access to data exfiltration with minimal human intervention. Traditional security stacks were built on static rule sets and manual investigation workflows, and they were not designed for that pace.

The first weakness lies in how detections, the rules that flag suspicious activity, get written. A skilled detection engineer might produce a few rules per week. Each one calls for intimate knowledge of the log source, an understanding of the attack technique, and careful tuning to keep false positives down. Once an organization adopts new SaaS tools or changes its configurations, those rules fall behind.

The second weakness appears after a detection fires. Hours of manual work follow: IP addresses are copied into threat intelligence tools, cloud logs are pulled, and disconnected systems are cross-referenced. Most of the alerts prove benign.

Dan Shiebler, co-founder and CTO of Artemis, drew an architectural conclusion: "You can't bolt intelligence onto a fundamentally static architecture. You have to start over, with AI as the reasoning engine, not an add-on."

Artemis does not apply generic rules. Its Claude-powered agents build what the case study calls a living model of each customer's environment, which takes in every entity, asset, behavioral baseline and cross-source relationship. An incoming event is judged against the full context of the user, the system and the organization, not just against a static set of rules. According to the case study, this context is what makes the detections effective.